**Q: Am I right that at Campfire it's the sales team, not just engineers, getting use out of Claude Tag?**

You are. Campfire builds an AI-native ERP for finance teams, and the Claude Tag guide for startups (November 13, 2026) reports that its CX (customer experience) Slack channel "exploded in popularity". Sales uses the channel "to validate certain functionality during prospect conversations" instead of having to "ping 10 different people." The guide says this kind of channel works well because sales can answer in the moment, while the customer is paying attention, and can operate more independently in early conversations. Nancy Jin, AI engineering manager at Campfire, said: "Claude Tag basically acts as our central knowledge base."